Next sprint, a catering-quote tool will start moving open conversations from Claude Opus 5.6 to Claude Fable 5.2, and the developer needs a pre-launch checklist. Preserved thinking, which decides whether a model can use thinking blocks (reasoning sent back from earlier turns), suggests three items.

1. **Does the target read the source model's blocks?** Even a more capable model may not. Claude Fable 5.2 can't read Claude Opus 5.6's blocks, so the API drops them without an error.
2. **Does the target accept the thinking type?** A type that the new model doesn't accept causes a 400 error.
3. **Do the system prompt, tools and earlier messages stay the same?** On a model with preserved thinking, a change fails the prefix check, and the request can get a 400 error. The exception to this item is a target model that doesn't accept system messages.